A jump in average grader score from 7.66 to 8.7 is how the hypothetical example in Claude Academy's Building with the Claude API course shows a prompt change paying off. The higher average indicates that extra guidance led to better answers. The difference between prompt v1 and prompt v2 was a single sentence placed below the question slot in the Python f-string:

```python
prompt = f"""
Please answer the user's question:

{question}

Answer the question with ample detail
"""
```